**Model availability of `TodoWrite` and the Task tools**

`TodoWrite`, `TaskCreate`, `TaskGet`, `TaskUpdate` and `TaskList` are the task-tracking tools that Claude Code offers, including to applications using the Python Agent SDK. By default they are available only on Claude Opus 4.7, Claude Sonnet 4.6, Claude Haiku 4.5 and earlier models. Every other model lacks them unless you opt in, and that includes model IDs that Claude Code doesn't recognize. This default set applies in Claude Code v2.1.268 and later; the TypeScript Agent SDK bundles that version from v0.3.268.